**api.anthropic.com is neither Google Cloud service**

`api.anthropic.com`, called with an API key, is not part of either Claude service that Google Cloud sells. Those two services are Claude Models on Google Cloud (Google managed), where Google operates the models on Agent Platform, and the Anthropic managed service, where Anthropic operates the Claude API. Someone whose requests go to `api.anthropic.com` with an API key uses neither one, even though the second has Anthropic in its name.